A backend developer prototyped a security-training tool in Claude Desktop, where a flagged request to Claude Sonnet 5.5 was re-run on Claude Sonnet 5 without any setup. He's now rebuilding it on the Claude API and plans to skip that part of the design, expecting the same handoff.

He shouldn't count on it. What he saw is automatic model switching, which is on by default in Claude Desktop, Claude Code and the other Claude apps. On the Claude API it isn't active by default for Sonnet 5.6 or Sonnet 5.5. An API customer who wants a flagged request to move to another model has to opt into fallbacks and configure them, following Anthropic's developer documentation.

Until he does that, no second model steps in: the API returns a 200 response with a stop reason, so his application needs to account for that result.